Turn-scoped system messages are a kind of mid-conversation system message in the Claude Messages API, that is, a `role: "system"` entry inside `messages`. The model receives one for a single turn. After that turn, the message remains part of the conversation history but adds no token cost. The feature is in beta and needs the `mid-conversation-system-clear-at-2026-08-21` beta header.